**Q: Can't the computer tool just press PageDown to move down a page? And where does a scroll land if no position is given?**

The Claude Messages API computer toolset has a dedicated `scroll` action, and its description rules out the keyboard approach in plain terms: "Do NOT use PageUp/PageDown to scroll."

As for position, the action's input type, `ComputerScrollInput`, has an optional `coordinate`. When it holds an (x, y) pixel coordinate, the screen is scrolled at that point. When `coordinate` is omitted, the scroll happens at the current cursor position. This input leaves it out and so scrolls wherever the cursor is:

```json
{
  "scroll_amount": 3,
  "scroll_direction": "down"
}
```